Naming the exact slide or element, along with the change wanted, is the recommended way to phrase an edit request. "Combine slides 5 and 6 into a single summary" shows the pattern, since it identifies two slides and one outcome. Specific wording pays off because the Claude for PowerPoint add-in is able to aim its edits at single slides or single elements.